**I've always treated the grader as ground truth. If a case keeps failing, isn't my Claude prompt the thing to fix?**

The grader can be wrong too, and a persistent failure is a reason to check it. When a case in your Claude app's eval fails in every round, suspect the grader, the component that scores outputs, and audit it before writing more prompt content aimed at that case.

Grading errors can be large enough to change a conclusion. In one measured case, re-grading shrank a claimed +9-point win to +3. So look at how the stubborn case is being scored first, and return to the prompt once you have confirmed that the failure is real.